**In `onUserJoin` for the Zoom Video SDK for Windows, I can just subscribe to everyone in the list, right?**

No. The Zoom plugin's Windows Video SDK skill says `onUserJoin` should subscribe only to remote users and always exclude the current user. Fetch yourself from the session, walk the list with `GetCount()` and `GetItem(i)`, and compare each entry before subscribing:

```cpp
void onUserJoin(IZoomVideoSDKUserHelper*, 
                IVideoSDKVector<IZoomVideoSDKUser*>* userList) override {
    IZoomVideoSDKUser* myself = sdk->getSessionInfo()->getMyself();
    for (int i = 0; i < userList->GetCount(); i++) {
        IZoomVideoSDKUser* user = userList->GetItem(i);
        if (user != myself) {
            SubscribeToUser(user);
        }
    }
}
```

`SubscribeToUser` is a helper in your own class that subscribes the user's video canvas to a window. Self video is subscribed separately, in `onSessionJoin`.